**`SESSION_DURATION_HOURS` in the long-horizon coding agent demo**

`SESSION_DURATION_HOURS` sets how long the agent in `anthropics/riv2025-long-horizon-coding-agent-demo` gets to work. The Makefile default of `SESSION_DURATION_HOURS ?= 1.0` gave it only 1 hour, whereas LEARNINGS.md says a typical full-stack build takes 2–6 hours. The Python code already defaults to `7.0` when the environment variable is absent, but the Makefile was overriding that with the lower value. The fix is this Makefile line:

```makefile
SESSION_DURATION_HOURS ?= 7.0
```